**Where Claude Code runs in Route B on Kubernetes**

In the Kubernetes variant of Binder Gauntlet's Route B, where each GPU step of binder design is submitted to a cluster as a batch job, Claude Code can run on any machine that meets two conditions. The machine has `kubectl` installed, and it has a kubeconfig context for the cluster. The cluster README in anthropics/life-sciences states that this machine needs no GPU of its own.